**The sampled bit in `traceparent`**

`traceparent` is the header that the Claude SDK adds to each request so the Claude API can attach its OpenTelemetry spans under the SDK's span. Its sampled bit reflects your own sampler's decision. When your sampler drops a trace, the bit is off, and the API emits nothing for that request. Your sampler therefore controls how many API spans reach a Console telemetry destination, the OTLP endpoint registered to receive them. API spans are in beta and available on the Claude API only.